It is easy to misread a 400 while testing preserved thinking on the Claude API, because a history edit can also fail a request. If a developer adds `thinking.block_binding` to the body and forgets the header, the request is rejected today without telling anything about the replayed thinking blocks. The clue is the tail of the message, `block_binding: Extra inputs are not permitted`. It points to the absent `thinking-binding-controls-2026-08-01` beta header and should not be counted as a result of the check.